# Questions and answers on getting started with Outcomes in Claude Managed Agents (beta)

**What has to exist before I define an outcome?**
The Claude Cookbook Outcomes guide (May 3, 2026) first creates an environment, a writer agent and a session with the Python SDK. Here `client` is `anthropic.Anthropic()`, and `MODEL`, `SYSTEM` and `TOOLS` hold your model name, system prompt and tool list.

```python
BETAS = ["managed-agents-2026-04-01"]

env = client.beta.environments.create(
    name="research-brief",
    config={"type": "anthropic_cloud", "networking": {"type": "unrestricted"}},
)
writer = client.beta.agents.create(
    name="Research Analyst", model=MODEL, system=SYSTEM, tools=TOOLS, betas=BETAS,
)
session = client.beta.sessions.create(
    agent={"type": "agent", "id": writer.id, "version": writer.version},
    environment_id=env.id,
    title="Brief: EV fast-charging unit economics",
    betas=BETAS,
)
```

**What does `user.define_outcome` give the session?**
It delivers a description of the deliverable and a rubric. The writer, which produces the work, reads the description. The grader, a second agent that only checks, reads the rubric.

**Where do I begin if I have never written a rubric?**
Start from a known-good example. Have Claude analyze why the example is good, then turn its analysis into criteria. That route reliably beats inventing criteria from nothing.

**How strict should the grader be?**
Lean strict, and demand evidence before a pass: a fetched page, a traced formula or a file:line reference. An overly harsh grader costs you an additional loop. An overly forgiving one ends the loop while the faulty version is still in place.

**Won't a strict grader complain about everything?**
It can, unless the rubric says what to ignore. With no such list, it churns on style nits, issues that already existed and scope creep. Spell out what is off limits, and have the grader self-check each finding before reporting it.